Once a cached Claude prefix passes its TTL (its lifetime), the in-memory data that supported it is promptly deleted. That data consists of cryptographic hashes and KV (key-value) cache representations, held in memory while the TTL lasts. Neither the prompt text nor the output Claude produced is stored. These are the terms of the ZDR-eligible (zero data retention) data handling for prompt caching, an eligibility that carries restrictions for Covered Models.